What did I ship, which projects received that work, and what portion of my Claude Code usage went to each project? Those three questions define the contents of the personal impact report written by Receipts, a plugin for Claude Code found in the Claude plugin marketplace. The report is intended for a self-review or for justifying usage to a manager.